# Troubleshooting: on-demand compaction returns no summary or is rejected

These entries cover on-demand compaction on the Claude API (beta header `compact-2026-09-04`). A request carrying `compaction: {"type": "summarize"}` normally returns one signed `compaction` block that summarizes the conversation, with the stop reason `"compaction"`.

**The call finishes, but there is no summary.**
Check `max_tokens`. It is a ceiling on the entire call, and any thinking that precedes the summary counts against it. A call that hits the ceiling yields no summary. Claude Opus 5.6 writes long summaries, so give it 16,000 tokens or more. When Claude Opus 5.6 runs at the `xhigh` or `max` effort level, raise the value to 64,000 or more and stream the response.

**The API rejects the request in the middle of tool use.**
The final `assistant` turn may end in a tool call that has no result yet. Send the tool results for that turn, then ask for compaction.

**The API rejects a request copied from a normal turn.**
Look for inherited parameters. `context_management` cannot be combined with on-demand compaction on one request. Three output controls are refused as well, since they would do nothing while summarizing: `stop_sequences`, `output_config.format`, and `tool_choice` of type `any` or `tool`.

**The summary arrived, but the API rejects the block when Python code sends it back.**
This happens when code calls `client.messages` and serializes blocks itself with a plain `model_dump()`. That call adds `citations: null` and `text: null` to the compaction block, which the API does not accept. The direct fix is to use `client.beta.messages`. If you serialize a block yourself, use one of these forms, where `block` is the returned compaction block:

```python
block.to_dict()
block.model_dump(exclude_none=True)
```